Microsoft Foundry (hosted on Azure) and Microsoft Foundry (hosted on Anthropic) have no fast mode model in common. Fast mode gives supported Claude models up to 2.5x higher output tokens per second.

| Foundry hosting | Fast mode models | API |
| --- | --- | --- |
| Hosted on Azure | Claude Opus 5.5 | Messages API |
| Hosted on Anthropic | Claude Fable 5.2, Claude Mythos 5.2 | Messages API |

In both cases, call a deployment of the `-fast` model and omit `speed`.